**Need the model list for `stop_reason: "refusal"` tests on bedrock-runtime. Messages API.**

That stop reason marks a classifier refusal: a safety check on the request or response declined it, and the reply holds no answer or only part of one. On Amazon Bedrock (bedrock-runtime), classifier refusals are available through the Messages API for eleven models.

| Family | Models |
| --- | --- |
| Fable | Claude Fable 5.2, Claude Fable 5.1, Claude Fable 5 |
| Mythos | Claude Mythos 5.2, Claude Mythos 5.1 |
| Opus | Claude Opus 5.6, Claude Opus 5.5, Claude Opus 5 |
| Sonnet | Claude Sonnet 5.6, Claude Sonnet 5.5 |
| Haiku | Claude Haiku 5.5 |

Claude Mythos 5 isn't among the eleven. Keep this test list apart from the one for Amazon Bedrock, which names eight models.